Who queried your compliance data, and with which key? The Compliance API logs most calls made to it in the Activity Feed, which lets a SIEM (security information and event management system) keep that history. The record is incomplete: some calls produce no activity even when they succeed, and a quiet stretch does not show an absence of queries. For activities where `actor.type` equals `api_actor`, `actor.api_key_id` points to a particular Admin API key or Compliance Access Key. The activity type is `compliance_api_accessed`, requested with `activity_types[]=compliance_api_accessed`.